A solo developer runs a bedtime-story app on a thin margin and doesn't mind where the model runs. After hearing that choosing a location costs extra on the Claude API, she worries that naming any location triggers the fee.

Only one value does. The `inference_geo` parameter, supported on Claude 4.6 and later models, sets where inference runs. The value `"global"` lets it run in any available geography and is billed at standard pricing. The 1.1x multiplier applies to `"us"`, which is US-only inference. In the Python SDK:

```python
client = anthropic.Anthropic()

response = client.messages.create(
    model="claude-opus-5-6",
    max_tokens=1024,
    inference_geo="global",
    messages=[{"role": "user", "content": "Tell a story about a sleepy owl."}],
)
```

If she omits the parameter, the workspace's `default_inference_geo` decides. A workspace whose default is `"us"` would then route those requests as US-only and bill them at 1.1x.